**Claude for iOS 1.260901, org is on Claude Enterprise with its own encryption key. Fine for chat search?**

No, that build is too old if you want chat search terms kept out of the request URL. Claude for iOS needs to be 1.260916 or later. Versions below that number, 1.260901 included, send what you type into chat search as part of the URL.

Your organization's key is a customer-managed encryption key (CMEK), and URL contents might be recorded in logs that it doesn't cover. Updating the iOS app to 1.260916 or later fixes this for chat search. Search boxes that look up projects, artifacts, or members by name are handled separately and send terms in the URL.